An agent's cache reads collapse at turn eight although nobody edited the prompt. On the Claude API, the questions to ask are concrete. Did the harness add or alter a structured-output format? Did `speed` switch? Was the task budget changed mid-task? Did a context-editing pass run, given that each pass breaks the cache? Is any dynamic content sitting above a `cache_control` breakpoint? A yes to any of these identifies a mid-task cache-breaker in prompt caching.